Marisol runs a small bakery and keeps up accounts on several social networks, plus her shop's listing on Google. She wants one place to see how her unpaid posts perform, publish new ones and answer customers.

Windsor.ai for Social Media, a connector listed in the Claude marketplace, covers that work. It analyzes and posts organic social content, meaning posts that are not paid ads, across seven platforms: Instagram, Facebook, TikTok, YouTube, LinkedIn, Threads and Google Business Profile. It also replies to comments and reviews, and it updates videos and listings. Marisol adds it with the "Add to Claude" button on its marketplace page, which opens in a new tab. From there she can ask Claude for reports on her accounts or request changes, and Claude asks her to confirm each change before it runs.